**How do I stop Claude Code's model from changing under me?**

*I figured `opus` was a fixed model. I want my team on one version until we decide to move.*

An alias like `opus` is not fixed: Claude Code's model aliases update over time. You can pin a version in two ways. One is to use the model's full name in place of the alias:

```bash
claude --model claude-opus-5-5
```

The other is to set the environment variable that belongs to the alias, such as `ANTHROPIC_DEFAULT_OPUS_MODEL` for `opus`. The form of a model name depends on your provider. The Anthropic API takes a full model name like the one above, while Amazon Bedrock takes an inference profile ID or ARN.